**When Claude for Government went GA, did the Claude Code command-line tool and the Microsoft 365 product go GA with it?**

No. Anthropic's announcement gave the products two different statuses. Claude for Government itself was announced as generally available (GA). Claude Code CLI, the command-line tool you mean, and Claude for Microsoft 365 were announced alongside it as available in early access. So at the time of that announcement, titled "Claude for Government is now generally available," one product had reached general availability, while Claude Code CLI and Claude for Microsoft 365 were both at the early access stage.